Network secrets are a Claude Code feature, announced in Anthropic's changelog, for storing an API key or token on a Claude Code cloud environment. Once a key is saved there as a network secret, Claude can call the API and use that key from any session in the same environment. Claude does not see the key while using it.